A security reviewer learns that Claude Code opens scripts to inspect them before the user has approved anything. She asks whether a symlink could steer that read elsewhere, and what happens when a file can't be read.

Because the privacy mod's hook runs before any approval, it follows no link that its walk sees. It walks each script name's components from the working directory with `$.fs.list` and reads a plain file only if none of them is a link. One gap remains: a link swapped in between by a process already writing the folder isn't covered.

A file that cannot be read, because it is missing, over 4 MiB or on a network path, holds nothing and the call goes on. A file that the engine could not hold as its rules checked it (`UNHELD`, `RULES_MOVED`) is refused, in words of its own.